**I want to shelve an agent for a month and bring it back later. Archiving is reversible, right? And will it kill sessions in progress?**

Archiving is permanent in Claude Managed Agents (beta), so it doesn't suit a temporary pause. Once archived, the agent becomes read-only, the API rejects updates to it, and the action cannot be undone.

Sessions in progress are not stopped: any session that already exists continues to run. What changes is that new sessions can no longer reference the archived agent. Since you expect to start sessions from this agent again next month, leave it unarchived. Archive an agent only when you no longer need to edit it or create sessions from it.